**`tags.claude_apps[<key>]` and date-range limits**

A `tags.claude_apps[<key>]` grouping, like any tag in `group_by[]` on the Claude API's beta endpoint `GET /v1/organizations/analytics/cost`, is subject to the date-range limits that apply to `claude_project_id`. For those limits, one such key counts as grouping by claude.ai Project. Placed beside `claude_project_id`, it needs daily buckets or none. Placed beside a Project tag (`tags.claude_project[<key>]`) or another `tags.claude_apps[<key>]` key, it counts as another dimension for the date-range limits, though not toward the maximum of 5 dimensions.